**For my per-model Claude API token totals, I add input and output tokens from the Admin usage report. That covers everything, doesn't it?**

That sum misses the cached tokens. The Claude Cookbook's per-model example adds four parts for each Messages Usage API (`usage_report/messages`) result: `uncached_input_tokens`, `output_tokens`, cache creation tokens (tokens cached for reuse) and `cache_read_input_tokens` (previously cached tokens reused). Cache creation isn't a single number. It is a nested `cache_creation` object, and you add its `ephemeral_1h_input_tokens` and `ephemeral_5m_input_tokens` fields. In Python, with `result` as one entry of a bucket's `results` list:

```python
uncached = result.get("uncached_input_tokens", 0)
output = result.get("output_tokens", 0)
cache_creation = result.get("cache_creation", {})
cache_creation_tokens = cache_creation.get(
    "ephemeral_1h_input_tokens", 0
) + cache_creation.get("ephemeral_5m_input_tokens", 0)
cache_reads = result.get("cache_read_input_tokens", 0)
tokens = uncached + output + cache_creation_tokens + cache_reads
```

The `.get` defaults count any missing field as 0.